**Decision Guide: Which Common Room Signals Matter at Each Account Stage**

The signals guide in the Common Room plugin's account-research skill says that signals, the observed activities of an account, should be read in the context of the account's stage. It names three stages: trial, mature customer and prospect.

**If the account is in a trial,** conversion signals dominate. The guide has two product signals about trials. A trial start shows that the account is actively evaluating, so it is time-sensitive and should be prioritized. Once the trial nears expiry, a decision point is approaching and action should be immediate.

**If the account is a mature customer,** the guide points to expansion and to churn risk, the chance of losing the customer. Two product signals speak to expansion. A rising count of active seats means that the account is expanding internally and offers an outreach opportunity. Use of new features means that engagement with the product is deepening, which the guide calls good for expansion talk.

**If the account is a prospect,** intent signals are paramount. The guide's intent category consists of 3rd-party signals, including these:

- Hiring for relevant roles indicates a growing team and existing budget.
- A funding announcement suggests that new budget is likely available, and the guide advises reaching out to congratulate the company.
- Company news or a press mention provides a good hook for outreach.

**If support tickets have been opened,** the guide reads them as potential friction. Its instruction for this product signal is to check for patterns.